**Q: I assumed reordering slides in Claude Slides needs a mouse. Is there any keyboard way?**

There is, through the slide's menu. In Claude Slides, press F6 until you reach the list of slide thumbnails, move to the slide you want, and press Shift+F10. On Windows, the Menu key works too. That's the key some keyboards have between the right Alt and Ctrl keys, and it opens the menu you'd get with a right-click.

The menu includes "Duplicate slide," "Add slide after," "Move left," "Move right," "Skip slide," and "Delete slide." Choosing "Move left" or "Move right" is how you change the slide order from the keyboard.